Claude Opus 4.5 is deprecated on Anthropic-operated platforms, and Claude Sonnet 4.5 is retired on those same platforms. Partner-operated platforms set their own retirement schedules. All requests to a retired model fail. The recommended replacements for both models don't accept a prefill, which is an `assistant` message placed last in `messages` of a Claude Messages API request.